**Q: If someone told Claude to skip two-step verification on a shared office computer, does that choice survive an admin sign-out?**

It doesn't. Claude keeps a record of the browsers on which a person chose to skip two-step verification, and the Claude Enterprise Admin API sign-out clears that record. The endpoint is `POST /v1/organizations/users/{user_id}/sign_out`, which is in beta and requires the `write:members` scope. The next time the person signs in from the shared computer's browser, Claude asks for the second step again. One caution for automation: a 200 response reports that the sign-out completed, but it isn't confirmation that this record was cleared.